An increase of about 30 percent in token count, with no edit to the prompt, is what a developer should expect after switching from Claude Haiku 4.5 to Claude Haiku 5.5. The cause is the newer tokenizer, which splits identical text into more tokens. Every model built on that tokenizer shows the same effect, and Claude Haiku 5.5 uses it together with Claude 4.7 and later models.